**Any terminal setup needed before I run `docker compose` for a self-hosted Claude Managed Agents upgrade, or can I use whatever shell I have open?**

Prepare the shell first. Clear the Anthropic variables, because Compose otherwise passes their values to your server, which uses them for model calls:

```bash
unset ANTHROPIC_BASE_URL ANTHROPIC_API_KEY ANTHROPIC_AUTH_TOKEN
```

If the stack uses extra Compose files, list all of them in `COMPOSE_FILE`. The list includes `docker-compose.yml` and any `docker-compose.override.yml`. For example:

```bash
export COMPOSE_FILE=docker-compose.yml:docker-compose.egress.yml
```

A stack with a custom project name also needs that name exported as `COMPOSE_PROJECT_NAME`. The `unset` applies to everyone, while the two exports depend on how your stack is set up.